Metric selection in `/claude-api build-eval`, the workflow that builds an eval for a Claude-powered app, controls display and nothing else. The owner picks from side-channel metrics, which are per-case measurements besides output quality, such as output length, cost and latency. Each picked metric is stored under `perf_fields` in `_state.json` and shows as a column, while unpicked metrics get no column. The runner records `model` and `usage` either way.